A bookshop owner asks Claude for a poster for an autumn reading series. She wonders whether the first image Claude produces is the finished one, or whether it gets looked at again before she receives it.

With the canvas-design skill, it gets looked at again. That skill is the file `skills/canvas-design/SKILL.md` in Anthropic's GitHub repository anthropics/skills, a set of instructions that Claude loads to make visual art as .png or .pdf files. Claude first writes a design philosophy, an aesthetic manifesto saved as a .md file, and then expresses it on a canvas.

After canvas creation comes a part titled "FINAL STEP". It tells Claude to take a second pass: return to the code behind the piece, then refine and polish further. The stated aim of that pass is to make the work "a philosophically designed masterpiece."